**Can another user on a shared machine message your Claude Code session?**

No: sessions run by a different operating-system user have no way to deliver a cross-session message into yours. The protection varies by platform. Under native Windows, a connection must begin by authenticating with a key readable by your user alone, whereas macOS and Linux limit the endpoint itself to your user. The endpoint guarded in these ways is the session's inbox socket, which Claude Code binds so that your own local sessions can reach each other.